A small wealth management firm has just signed several new clients, and its operations lead, Priya, has a stack of onboarding paperwork for each one. She would like help with reading the documents, checking them against the firm's rules and spotting whatever is missing.

KYC Screener, a plugin listed on the Claude marketplace, is described as doing those three jobs. KYC stands for "know your customer", the checks a firm runs on a client it takes on. The listing sums up the plugin in one line: "Parses onboarding docs, runs the rules engine, flags gaps". Parsing covers Priya's reading, the rules engine covers the check against the rules, and the flagged gaps show what still needs attention.

Priya can find the plugin at claude.com/marketplace/plugins/kyc-screener, where the page offers an "Add to Claude" link that opens in a new tab.